An angel investor weighing a stake in a logistics startup keeps returning to two questions: how much of the market the company holds, and how easily a rival could take it away. The Market Position part of the `/competitive-analysis` command addresses both. It is the third of five parts in the framework used by the research-agent demo in anthropics/claude-agent-sdk-demos. The command asks the agent to cover market share estimates, key competitors, competitive advantages, and weaknesses and vulnerabilities. It labels the advantages with the word "moats", the features that protect a business from competitors. The share figures are requested as estimates, so the investor reads them as approximations. Strengths and weak points both appear on the list.